**What Claude Duet for Mac inherits from existing organization controls**

An organization that already manages Claude Desktop will find that Claude Duet for Mac honors some of its controls and ignores others. The Mac app is available to organizations on Team plans, and on Enterprise plans in the private beta. Two of its features matter most here: computer use (a beta feature, off by default, in which Claude sees, clicks, and types in allowed apps) and folders (in which Claude searches and reads files in folders a member adds).

Some controls carry over. The organization's App access list covers Claude Duet too, with one exception: it doesn't apply when a member shares their screen on a call. Claude Desktop's configuration profile also carries over in part, because computer use and folders obey its computer use, folder, and organization limits.

Other controls stop at Claude Desktop. The tool policies in that same profile aren't followed, and Claude Duet doesn't read Claude Desktop's other keys, proxy settings among them. Switching off Cowork or auto mode for the organization has no effect on Claude Duet.

Record keeping doesn't extend to Claude Duet either. Its chats, along with their screenshots and text from files, aren't in the Compliance API yet, and Cowork monitoring shouldn't be relied on as a record of them.

For settings beyond the inherited limits, an admin deploys a second configuration profile. It targets the preference domain `com.anthropic.aibo.macOS` and uses the same key names as the Claude Desktop profile. A value in it counts only when the profile enforces that value.